**Replacing the spreadsheet of who may use the agent**

On a film production, a coordinator tracks in a spreadsheet which crew members have been handed the key to the shot-list agent's server. The list is out of date, and every holder has the same access.

Self-hosted Claude Managed Agents separates callers within one deployment through single sign-on. Turn it on, map groups from your identity provider to the `developer` or `user` role, and keep the server API key for administrators only.

The production also runs a second deployment for a higher trust level, whose workers (the programs that run the agent's shell and file tools) reach the footage archive. There, give a role only to the callers allowed at that level, and set no `default_role`. This matters because any caller with a role can run sessions in every environment of that deployment.